The Cancel a Message Batch endpoint on the Claude API (`api.anthropic.com`) is called from curl as a POST with no body:

```bash
curl https://api.anthropic.com/v1/messages/batches/$MESSAGE_BATCH_ID/cancel \
    -X POST \
    -H 'Content-Length: 0' \
    -H 'anthropic-version: 2026-10-21' \
    -H "Authorization: Bearer $ANTHROPIC_API_KEY"
```

`$MESSAGE_BATCH_ID` holds the ID of the batch to cancel. `Content-Length: 0` declares the empty body, `anthropic-version` is set to `2026-10-21`, and the API key in `$ANTHROPIC_API_KEY` is sent as a bearer token in the `Authorization` header.